**Why timelines fail in plant root cause work: Claude for Manufacturing**

Claude for Manufacturing is a plugin in Anthropic's claude-plugins-official GitHub repository. Its skills cover plant work such as quoting make-to-order jobs, writing nonconformances and 8Ds, diagnosing breakdowns and reporting the morning numbers. It is a reference implementation, not actively maintained or monitored, and is provided AS IS, without warranty.

One of its skills, `root-cause-capa`, carries a reference file on time alignment, meaning the reconciliation of timestamps from different systems onto one timeline. The file calls this the highest-risk failure mode in the skill. Getting the timeline right, it argues, is most of the work in a root cause investigation, and getting it wrong yields a "spurious correlation stated confidently", which is worse than producing nothing. Alongside shift boundaries, it ranks time alignment as the highest-risk correctness issue in the whole plugin.

The difficulty arises because four systems recording one event will disagree about when it happened. The historian, which samples at high frequency, often logs UTC and often omits the timezone. The MES (manufacturing execution system) usually keeps local plant time and attributes events to a shift rather than a clock. The ERP (enterprise resource planning system) uses local time but posts at transaction time rather than event time. The maintenance system records whenever the technician got round to the entry, which may be hours later or the next morning.

In the reference's view, none of these records is wrong, since each system answers a different question. The damage comes from laying them side by side unreconciled. Its illustration is a bearing that failed at 14:10 sitting next to a tolerance excursion at 18:10, with the four-hour gap vanishing into a confident sentence about causation.